**Why Claude Code may skip a repository's `AGENTS.md`**

A `CLAUDE.md` or `CLAUDE.local.md` in the working directory, or in a directory above it, decides which project instructions Claude Code loads by default. With either one present, only the `CLAUDE.md` files are read. With both absent, Claude Code turns to `AGENTS.md`, the instruction file shared with other coding agents. This direct read requires v2.1.277 or later, and some sessions cannot perform it. There is a third case: when a `CLAUDE.md` already imports `AGENTS.md`, the `CLAUDE.md` is read and the imported content comes along with it.